**Can Claude Code clobber a file I already have when it thinks it's making a new one?**

*I asked Claude Code to create a helper file a while back and it replaced one with the same name without telling me. Is that still how it behaves?*

That behavior was addressed in Claude Code 2.1.359, released January 5, 2027. The release improved Write, the tool Claude uses to create files, so that Claude checks whether a file already exists before creating one. Earlier, Claude could replace the existing file without a word. To see whether your installation includes the change, run:

```
claude --version
```

If the number shown is below 2.1.359, your copy predates the improvement.